The testdino-sessions skill, in the TestDino plugin of anthropics/claude-plugins-community, lists four examples under "Good requests for this skill":

```text
list exploratory sessions in a project
create an exploratory session for auth regression
assign a session to alice@example.com
update session state to under review
```

The examples cover listing, creating, assigning by email address and changing the state of TestDino exploratory testing sessions.